**Pasted the sample, got `NotImplementedError`**

*I thought Anthropic's Python token refresher for Linked billing was ready to run as is. What's left for me before we deploy to several containers?*

Storage and cross-replica locking are yours to supply. In the sample (Claude Platform OAuth, beta), `load_tokens()` and `save_tokens()` are stubs:

```python
def load_tokens(connection_id: str) -> ConnectionTokens:
    raise NotImplementedError("Read the tokens from your secret store.")
```

Connect both to your secret store. The lock, one `threading.Lock` per connection ID, protects a single process only, so multiple replicas need a lock that they all share. Waiting and resending after a `429` or a `503` refusal is also left to you, as is pausing other customers' refreshes after a lost refresh.

One safeguard is already in place. `ConnectionTokens` keeps both tokens out of its printed form:

```python
refresh_token: str = field(repr=False)
access_token: str = field(repr=False)
```